**Q: Claude ran my iOS app in Claude Code Desktop but no simulator pane appeared. Why?**

There are two causes to consider. Claude may not have recognized that you wanted to run or test the app, or the simulator tooling may be missing from your Mac. The iOS Simulator pane, in public beta on macOS, normally opens automatically when Claude builds, installs, launches, or checks your app in a simulator. It relies on Apple's simulator tooling, which the desktop app doesn't include. For the first cause, say explicitly that you want the app run in the iOS Simulator. For the second, confirm that Xcode and the iOS simulators are installed. Also check that you have Claude Desktop v1.24012.0 or later and that your organization allows the pane.